**A Messages API hostname that starts with a resource name**

A request to Claude whose hostname ends in `.services.ai.azure.com` and whose path reads `/anthropic/v1/messages` needs a resource name placed at the very front of the host. In curl that name is taken from `$ANTHROPIC_FOUNDRY_RESOURCE`. The platform addressed this way is Microsoft Foundry, and the operation is the Messages API's beta Create a Message endpoint. The command's first line is:

```bash
curl https://$ANTHROPIC_FOUNDRY_RESOURCE.services.ai.azure.com/anthropic/v1/messages \
```